The Claude Office add-in detects a tenant's national cloud automatically at sign-in, using the authority host that Office reports, and resolves the matching Microsoft Graph and Entra endpoints. As a result, most sovereign tenants need no cloud config. The required step for GCC-High, DoD and 21Vianet tenants is bringing their own Entra app through the manifest key `graph_client_id`, since Anthropic's multi-tenant app exists only in the commercial cloud.